Consider a turn on the Claude API that is capped at five web searches and then resumed with a resumption token. The cap of five now applies to each request instead of to the turn overall, so the turn can finish with more than five search calls. This per-request counting is how the web search tool's `max_uses` parameter works under Resumable Messages, which is in beta.